**How to prepare for building Canopy as its plan specifies**

Canopy is the JIRA-like project management app specified in `prompts/canopy/BUILD_PLAN.md`, part of the GitHub repository `anthropics/riv2025-long-horizon-coding-agent-demo`. That repository was made for the AWS re:Invent 2025 demo. It is archived, receives no further updates or security patches, and its README says to treat the code as a starting point rather than a production-ready template. These steps follow the plan's prerequisites and its rules on types.

1. **Install the development tools.** The plan requires Node.js 20+ for development and accepts either pnpm or npm as the package manager.

2. **Have a modern browser available.** Chrome, Firefox, Safari and Edge are the browsers named.

3. **Configure Vite, the build tool, for static build output.** The output should be optimized for CDN delivery, which the plan describes as code splitting and minification.

4. **Add styling and routing.** Tailwind CSS v4 is set up with the `@tailwindcss/vite` plugin, and React Router is configured for client-side routing.

5. **Decide on source maps.** They serve debugging and are optional in production.

6. **Treat the Zod schemas as canonical.** The definitions of Canopy's core data entities live in `shared/src/schemas/`. The plan's prose descriptions of entity fields are only human-readable context.

7. **Derive types instead of writing them.** The file `shared/src/types.ts` opens with the comment "ALL types derived from Zod schemas, NEVER manually defined".

8. **Import from the shared package.** The plan instructs the coding agent to "ALWAYS import types from @canopy/shared — never redefine them." Frontend and backend code both take their types from that package.